# Briefing: multi-tenant MCP servers in Claude Code plugins

**Purpose.** Some Model Context Protocol (MCP) servers serve many workspaces or tenants, so a plugin must say which one a request is for. The plugin-dev toolkit's MCP authentication reference shows two ways to do this.

**Pattern one, a header.** The workspace ID travels next to the Bearer token:

```json
{
  "api": {
    "type": "http",
    "url": "https://api.example.com/mcp",
    "headers": {
      "Authorization": "Bearer ${API_TOKEN}",
      "X-Workspace-ID": "${WORKSPACE_ID}"
    }
  }
}
```

**Pattern two, the URL.** The tenant forms part of the address: `"url": "https://${TENANT_ID}.api.example.com/mcp"`.

**User setup.** Each person supplies their own values:

```bash
export WORKSPACE_ID="my-workspace-123"
export TENANT_ID="my-company"
```

Setting variables before using the plugin is the first of the reference's tips for users. It also asks them to keep tokens secure and private, rotate them regularly, use different tokens for dev and prod, leave `.env` files out of git and review OAuth scopes before authorizing.

**Security baseline.** The header example follows the recommended practices, because the token comes from an environment variable and the address uses HTTPS. The full list is to use environment variables, document the required ones in the README, always use HTTPS or WSS, implement token rotation, keep tokens in env vars rather than files, and leave authentication to OAuth when it is available.

**The error to recognize.** A 403 Forbidden response means that the token is valid but lacks permissions. Verifying the workspace or tenant ID is one of the listed checks, together with reviewing scope and permissions. Access may also need an admin's approval.